A bar association panelist is preparing a talk on whether AI can be trusted in a field where a single mistake can damage a client's rights. He wants a short statement from someone whose company puts a language model in front of patent attorneys.

Anthropic's case study on Solve Intelligence offers one. Angel Wang, Partnerships Lead at Solve Intelligence, said: "There is zero margin for error in the patent world, so we need to have extremely high trust in Claude to perform. And Claude delivers." Solve Intelligence builds AI for patent work on the Claude Platform. In its product, Claude does the heavy reading, searching and drafting, and the attorney makes every call. The panelist should attribute the verdict to Wang as the vendor's own view of Claude.